**Better messages than "something went wrong"**

A patent-search product shows one generic failure banner for every large background search that dies. Support staff can't tell a search that ran too long from one that used too many workers.

These searches are workflow runs in Claude Managed Agents (beta), executions of agent-written programs that run many agents. The `result` on `workflow_run.status_ended` names the cause:

```json
{"type": "error", "error": {"type": "timeout_error", "message": "..."}}
```

`timeout_error` means the run reached its lifetime limit, which the agent can set. `thread_limit_error` means it went over its limit on the agents a workflow starts. `unknown_error` means the server couldn't continue the run, or the run exceeded one of the server's other limits on workflows. A fourth type, `program_error`, covers failures of the workflow itself. Map each type to its own banner, and treat unrecognized error types as errors.